**Q: We deployed Claude for M365 against our own cloud endpoint, so it shouldn't talk to claude.ai at all, right?**

It still does. In every deployment, including third-party platform ones, Claude for M365 sends feature-flag requests to `claude.ai`. These ask which features the add-in should show.

Each one contains the device identifier and the Office app in use. If the user is signed in to Office, it contains the Entra ID tenant ID as well. Three further values are included with a Claude account sign-in: the user's email address, account ID, and organization ID. The Claude account token also goes along with these requests.